The "Two Roles Pattern" guide in the Zoom plugin's Cobrowse SDK skill sets a rule for how a Zoom Cobrowse integration presents its PIN. The UI should always show one PIN with a clear label, and the guide offers "Support PIN" as an example of such a label. That same value should then be reused in agent links. The PIN meant for agents is the one emitted by the customer SDK event `session.on("pincode_updated", ...)`.